Up to 2 hours can pass with nothing recorded about Anthropic personnel accessing covered data, counted from the moment the recording feature turns on for a Claude Platform workspace. That feature comes on when Enterprise Frontier Safeguards (EFS) is enabled, and it can't be switched off for the workspace afterward. It is called Access Transparency.